**Q: Any setting to change before giving Claude five big documents to analyze for a valuation?**

Raise the effort level. You'll find it in Claude's model menu, and it sets how deeply Claude reasons. For multi-document financial analysis, a higher level is worth using. A typical case is biotech due diligence, where Claude Opus 5.5 reads a 10-K, a 10-Q, a proxy, a clinical trial protocol and patent filings at once and reasons through the dependencies between them. The setting is no substitute for complete inputs, because the output is mostly determined by what Claude is given to read, so attach the full filing set as well.